`/claude-api` is the skill that the CLAUDE.md of the Managed Agents MCP server (TypeScript) quickstart tells Claude to invoke first whenever a user asks to set up, extend or debug the server. The skill loads the full Managed Agents API reference, covering agents, sessions, events and environments. Claude is told to treat that reference as the source of truth for any SDK call, with the instruction "Don't guess field names."